A tabletop role-playing companion app sorts players into three lanes by whether Anthropic has limited them: normal, limited, cut off. The developer asks which lane a player should land in if Claude Platform someday returns a fourth word.

The value comes from `enforcement_status`, a field on each user profile (the Claude API's record for an end customer). It reads `unrestricted` when the profile shows no open action, `restricted` when at least one action is open and none is a ban, and `banned` when a ban is open. Anthropic can add values, so code must cope with one it has never seen.

Treat an unrecognized `enforcement_status` as `restricted`, not as `unrestricted` or `banned`. The player goes in the limited lane. A restriction limits how Anthropic serves the customer, and some of their requests might still succeed.